**Design note: the knowledge base behind a Claude RAG agent in LangChain 0.1.x**

*Context.* A retrieval-augmented generation (RAG) agent looks up stored knowledge to support its language model. This note records how the March 14, 2024 Claude Cookbook tutorial "Claude RAG agents with LangChain v1" structures that store in Python.

*Input.* The data comes from the Hugging Face dataset `jamescalam/ai-arxiv2-chunks`. Every record carries one piece of a paper's text in `chunk`. Around it sit identifiers (`doi`, `chunk-id`, `id`), descriptive fields (`title`, `summary`, `authors`, `categories`), a link to the paper in `source`, and the dates `published` and `updated`.

*Component 1: embeddings.* Text has to become vectors before it can go into a vector database. Voyage AI's embedding models do this work, reached through LangChain's `VoyageEmbeddings` class in the `langchain_community.embeddings` module. The selected model is `voyage-2`, and a Voyage AI API key is required.

*Component 2: vector database.* The vectors need a place where they can be stored and queried. Pinecone provides it, using the package `pinecone-client==3.1.0`. Pinecone needs a key of its own, and that key is free.

*Initialization order.* Voyage AI is connected first and Pinecone second:

```python
from langchain_community.embeddings import VoyageEmbeddings
embed = VoyageEmbeddings(voyage_api_key=VOYAGE_API_KEY, model="voyage-2")

from pinecone import Pinecone
pc = Pinecone(api_key=PINECONE_API_KEY)
```

`VOYAGE_API_KEY` and `PINECONE_API_KEY` are string variables that hold the two keys. The constructors name their key arguments differently: `VoyageEmbeddings` takes `voyage_api_key`, while `Pinecone` takes `api_key`. The resulting `embed` object creates embeddings, and `pc` is the Pinecone client.